Grounding in the shopping agent of Claude for commerce, an open-source blueprint for commerce agents on Claude, ties both statements and cart actions to tool output. The agent states products, prices, availability, and store terms only from tool results in the conversation. Writes to the cart accept a product ID only if a catalog or order tool returned that ID during the same session.